Clients, servers and models that use the Model Context Protocol (MCP) differ widely in sophistication. A feature that works only if all participants are equally capable is a poor fit for that mix, so MCP prefers one that degrades gracefully. Among the design principles used to evaluate MCP proposals, this preference goes by the name "interoperability over optimization."